The Clinical Trial Protocol skill in anthropics/healthcare names three groups as its target users: clinical researchers, regulatory affairs professionals and protocol writers. It is a Claude Code skill in the Claude for Healthcare plugin, and it gives these users preliminary clinical trial protocols for medical devices or drugs, which still need professional review before a study proceeds.